A freelance developer named Tomasz has just added `@zoom/react-native-videosdk` to a fitness coaching app. He now needs to know where the video configuration goes and what it should contain.

According to the React Native Video SDK setup guide in the Zoom plugin, a partner-built plugin in Anthropic's knowledge-work-plugins GitHub repository, the app is wrapped in a provider component called `ZoomVideoSdkProvider`, which takes a `config` object:

```tsx
<ZoomVideoSdkProvider
  config={{
    domain: 'zoom.us',
    enableLog: true,
    appGroupId: '<ios-app-group-if-needed>',
  }}
>
  <App />
</ZoomVideoSdkProvider>
```

The guide's example has three fields. It sets `domain` to `'zoom.us'` and `enableLog` to `true`. The third field, `appGroupId`, holds an iOS app group, and the placeholder shows that it is supplied if needed. Tomasz places his own `<App />` between the provider's tags and replaces the placeholder if his iOS build calls for an app group.